A code reviewer is checking a colleague's pull request that adds Zoom video sessions to a Unity training simulator. He wants to compare the calls against documentation and needs to know where to look.

The `zoom-video-sdk-unity` skill in the partner-built Zoom plugin, found in the anthropics/knowledge-work-plugins GitHub repository, names three places under "Key Sources":

- Docs: https://developers.zoom.us/docs/video-sdk/unity/
- API reference: https://marketplacefront.zoom.us/sdk/custom/unity/index.html
- Broader guide: `../SKILL.md`

The first is the Zoom Video SDK documentation for Unity. The second is the API reference, the entry that matches his task of checking calls. The third is a file inside the plugin itself: because the Unity skill lives at `partner-built/zoom-plugin/skills/video-sdk/unity/SKILL.md`, the relative path leads one folder up to the parent Video SDK `SKILL.md`, which the skill labels the broader guide.